A cost request with neither group-by value returns a single row that totals the whole range, which makes it the check for a Usage and Cost Analytics API report grouped by project and project tag (beta, Claude Enterprise). In Python:

```python
import anthropic

client = anthropic.Anthropic()

rows = client.beta.organization.analytics.cost.list(
    starting_at="2026-11-01T00:00:00Z",
    ending_at="2026-12-01T00:00:00Z",
    limit=1000,
)

for row in rows:
    print(row.cost.amount)
```

The `amount` values from all rows and all pages of the grouped report should add up to this figure, apart from rounding in the last few decimal places. Amounts are decimal strings in cents.